**Q: Recommended way to install scvi-tools for the Bio-Research plugin?**

Conda. The scvi-tools environment reference in Anthropic's Bio-Research plugin (`environment_setup.md`) marks a Conda environment as the recommended option. You create an environment called `scvi-env` on Python 3.10, activate it, and install scvi-tools with pip. The reference then installs a CUDA 11.8 build of PyTorch for GPU acceleration, which it recommends for large datasets, and finishes with two common dependencies, scanpy and leidenalg.

```bash
conda create -n scvi-env python=3.10
conda activate scvi-env

pip install scvi-tools

# For GPU acceleration (recommended for large datasets)
pip install torch --index-url https://download.pytorch.org/whl/cu118

# Common dependencies
pip install scanpy leidenalg
```